**My request validator needs an allow-list for Claude's thinking modes. How many are there?**

*I'm adding schema checks before we call `messages/create`, and I want to know what goes alongside the adaptive one.*

There are four. On a Claude Messages API request, the `thinking` object's `type` is `"adaptive"`, `"disabled"`, `"between_tools"`, or `"enabled"`. The first of these is adaptive thinking, in which Claude determines whether to think at all and how much. Next to `"adaptive"`, your schema can allow two optional fields: `display`, which picks the text that thinking blocks hold, and `block_binding`, which needs the `thinking-binding-controls-2026-08-01` beta.

```json
{"thinking": {"type": "adaptive", "display": "summarized"}}
```

Passing your allow-list doesn't guarantee success, because acceptance varies by model. Claude Opus 4.5 and Claude Haiku 4.5, for instance, return a 400 error for `"adaptive"`.